Where should the token live? A freelancer building a dependency-upgrade bot in Go asks this when her first client hands over GitHub access. Her draft keeps the token in the same config struct that describes the bot's model and tools.

Claude Managed Agents, reached through `client.Beta` in the Go SDK, separates the two. An MCP server is an external server, named by URL, that supplies tools to the agent. The agent only declares the server, with a name and a URL and no authentication. The credentials go into a vault, an object that holds credentials for MCP server URLs, and the session attaches that vault when it is created. Auth does not belong in the agent definition.

She splits her struct in two. The `client.Beta.Agents.New` call gets `MCPServers` with no token, and the `client.Beta.Sessions.New` call gets `VaultIDs: []string{vault.ID}`.